To pay less when a refused Claude conversation is resent to a second model, first identify the platform that handles the traffic, because it decides which beta header values are valid. `server-side-fallback-2026-07-01`, for example, is listed for Microsoft Foundry but not for Amazon Bedrock, whereas `fallback-credit-2026-07-01` is listed for both. The feature that these headers enable is fallback credit, a beta available only on the Messages API.